**What URL do I hit to see the change history of a memory store?**

Send a GET request to the List Memory Versions endpoint, which is part of the beta memory stores API. On the Claude API the address is:

```
GET https://api.anthropic.com/v1/memory_stores/{memory_store_id}/memory_versions
```

The one path parameter is `memory_store_id`, the ID of the store whose history you want, which starts with `memstore_`. Each version that comes back records one change to a memory in that store: a creation, a modification or a deletion. Results arrive newest first. To narrow them to a single memory, add the `memory_id` query parameter with that memory's `mem_...` ID.